An education company hosts coding-tutor agents for two schools. It created a workspace for each school inside one Google Cloud project and assumed that the worker serving the first school could see nothing belonging to the second.

That boundary doesn't exist on Claude Models on Google Cloud (Anthropic managed). There, a self-hosted worker for Claude Managed Agents (beta) authenticates with the cloud platform's credentials instead of an environment service key. The worker's IAM role applies to every workspace in the Google Cloud project. Splitting the schools into two workspaces within that project therefore puts no limit on what either worker can reach.

An environment service key is scoped to one environment's work queue, but this worker doesn't authenticate with one. Since student code is untrusted, the company should give each school's workload a separate Google Cloud project.